# Troubleshooting: Claude Tag Doesn't Use Asana After the Connector Was Added

**Symptom.** An admin saved the Asana connector for Claude Tag, but Claude isn't filing tasks or reporting project status in a conversation.

**Check 1: Is the connector on in this channel?** Claude can file Asana tasks and pull project status only in channels where the connector is on.

**Check 2: Is the connector live?** Go to a channel where it is on, start a new thread, and send:

```text
@Claude what can you access from this channel?
```

Once the connector is live, Asana shows up in the list Claude returns.

**Check 3: Did the thread start before the connector was added?** New threads pick up a connector on their own. An existing thread behaves differently: there you have to ask Claude to use the service by name. A message such as "@Claude use Asana to file a task for this bug" does that. Starting a fresh thread also works.

**Check 4: Is the Asana plugin installed?** The connector should be paired with the Asana plugin from Anthropic's plugin marketplace, because the plugin is how Claude knows how to call Asana's API. If the connect form offered to include the plugin, that box should have stayed selected. If the form didn't offer it, or the box was cleared, add the plugin on the **Skills and plugins** tab of the Claude Tag admin settings.